September 18, 2026, 00:00 UTC is the cutoff to check when asking where files, batches, Skills, prompts and outputs are kept. A workspace created before that moment might have its data stored, its requests handled and its inference run outside AWS. Otherwise Anthropic performs all three on AWS infrastructure. Subservices can still change without notice on both sides of the date. These terms describe Claude Platform on AWS, the offering that Anthropic operates and AWS Marketplace bills.